**Is there a `branch` or `ref` parameter for GitHub repos in Claude Managed Agents? Our evaluation runs must all see identical code.**

The field you want is `checkout` on the `github_repository` resource (`Checkout` in C# and Go). It takes an object whose `type` says which kind of ref you mean. For identical code on every run, pin a commit by its SHA:

```python
{
    "type": "github_repository",
    "url": "https://github.com/org/repo",
    "checkout": {"type": "commit", "sha": "..."},
}
```

Replace `...` with the commit's SHA. To start from a branch instead, use `{"type": "branch", "name": "main"}` with your branch's name. The field is optional, and a resource without it gets the repository's default branch. Claude Managed Agents is currently in beta.